**Why a non-streaming request ends after 5 to 6 minutes**

A non-streaming request in Claude Code can stop after 5 to 6 minutes with no response even though a much longer timeout was configured. Two clocks govern each attempt, and the earlier one wins. The first is the request timeout: 300 seconds in a local session, or the value of `API_TIMEOUT_MS` if it is positive. The second, which raising `API_TIMEOUT_MS` does not extend, produces that default 5 to 6 minute cutoff where it runs. It is called the body idle timeout.